# Questions and Answers on the Claude API's Beta Types

**What can go in the `anthropic-beta` header?**
Beta names go there, and the Claude API's Beta reference describes them with the type `AnthropicBeta`. A value can be a string or one of the names that the type lists. The list includes `output-128k-2025-02-19` and two dated computer-use names, `computer-use-2024-10-22` and `computer-use-2025-01-24`, with 54 more besides those three.

**Which currencies does `BetaCurrency` allow?**
It allows one, `"USD"`. A separate type, the `BetaMonetaryAmount` object, represents a monetary amount in a specific currency.

**Is `BetaErrorObject` a single fixed shape?**
No, it is a union of variants. `BetaAuthenticationErrorObject`, `BetaBillingErrorObject` and `BetaInvalidRequestErrorObject` are three of them, and 6 more complete the union.

**Which beta error codes mention MCP servers?**
Two codes do, and each has an error details object, which is an object whose `error_code` field names the error. `BetaOrganizationMCPServersDisabledErrorDetails` carries `organization_mcp_servers_disabled`, and `BetaMCPServerNameInvalidErrorDetails` carries `mcp_server_name_invalid`.

**Is there a code about beta enrollment?**
Yes, `organization_not_enrolled_in_beta` has a details object, `BetaOrganizationNotEnrolledInBetaErrorDetails`.

**Are there codes about IP ranges, regions, remote sessions, timeouts or storage?**
The Beta reference defines a details object for one code on each of those topics. In the same order, the codes are `ip_not_in_allowed_range`, `region_not_supported`, `remote_sessions_not_enabled`, `request_body_timeout` and `storage_in_use`.